A listed storage destination ties up the name of its bucket in Enterprise Frontier Safeguards (EFS, beta) customer-owned storage on Amazon S3. If you've deleted a bucket that a workspace used, and its entry still appears under **Storage destinations** in the Claude Console, don't create a bucket with that same name again. Choose a different name and go through the setup for a new bucket.